**Q: My shell has both Claude federation variables and a leftover `ANTHROPIC_GOOGLE_CLOUD_*` variable. Which will the `ant` CLI go with?**

Federation, as long as its variables are complete. In `ant`, the settings for Claude Models on Google Cloud (Anthropic managed) rank after the Workload Identity Federation environment variables and before the active profile.

The leftover matters once the federation variables are gone. Those Google Cloud settings are the project, the workspace ID and the location, supplied through `--google-cloud-*` flags or `ANTHROPIC_GOOGLE_CLOUD_*` variables, and a single one is enough for the CLI to use them. In that case `ant` takes its credential from Google Application Default Credentials, ahead of your active profile. Unset the stray variable if you want the active profile to apply.